**Q: Handoff note for a coworker: which IDs should I write down before they run the MCP tunnel installer on our VM? We're using the federated login route on Claude Platform.**

Write down two values: the Workload Identity Federation rule ID, which starts with `fdrl_`, and your organization ID. The federated route is called programmatic access, and it lets the tunnel's setup component authenticate to the Tunnels API through that rule. MCP tunnels on Claude Platform are in research preview.

Your coworker exports both values in the shell before starting the Docker Compose `setup` service:

```bash
export ANTHROPIC_FEDERATION_RULE_ID=fdrl_...
export ANTHROPIC_ORGANIZATION_ID=00000000-0000-0000-0000-000000000000
docker compose run --rm setup
```

The zeros are a placeholder for your real organization ID. The same run also needs `ANTHROPIC_IDENTITY_TOKEN`, an OIDC JWT minted by the host's identity provider.